**I have a document that needs my full signature in one spot and only my initials in another. Does the PDF Viewer plugin for Claude have something that covers both, and what does it put on the page?**

The `/sign` command covers both. In the PDF Viewer plugin for Claude, `/sign` places either a signature image or an initials image on a PDF. Its description reads "Place a signature or initials image on a PDF", so the thing added to the document is an image of the signature or of the initials. After placing signatures, the plugin lets you download the annotated copy of the PDF.